**Brokered Microsoft Entra sign-in and the proxy**

Brokered Microsoft Entra sign-in in Claude Desktop on 3P goes through Company Portal on macOS and Web Account Manager on Windows. Both of those components follow the OS proxy settings, so this sign-in traffic does too, and the pinned keys `egressProxyUrl` and `egressProxyPacUrl` are not what it uses. Set the OS proxy settings through the MDM that manages the device.